Adding the advisor tool to a Claude API request turns on the advisor strategy, in which an executor model, the smaller model running the loop, escalates hard decisions to a stronger model. The tool is a beta feature. The strategy is available on two other surfaces as well: on Claude Managed Agents you give the session an advisor, and Claude Code can escalate hard decisions with the advisor tool.